The Claude Console isn't where cloud resources go for Enterprise Frontier Safeguards (EFS, in beta) on requests sent through a software vendor's product. Don't add them there for those requests. The company holds its own bucket and key, and it asks the vendor how to set them up. The vendor then connects them and turns on EFS in its product.